A computer scientist returns from a conference to a run that finished days earlier. He wants one message that tells him what happened, and he wonders whether it will include Claude's own opinion of the proof.

The math-proof plugin's siege skill specifies that closing message. It tells Claude to set state.md to "phase: finished" and then report where proof.md is, how many rounds ran and why the loop ended (the ledger script's verdict line), and how many worker queries ran, how many were answered and how many ended partial. The report also says in one line whether the goal was ever replaced or raised, and it quotes the judge's Status paragraph from the finalize reply. The skill adds: "Do not restate or assess the mathematics yourself." In this skill the orchestrating session does none of the mathematics; judge and worker sub-agents do it.